Kwame starts a codebase-wide bug sweep in Claude Code before lunch and approves the launch. When he returns, he finds permission requests from the agents waiting for him, though he assumed his one approval had covered everything.

The sweep is a dynamic workflow, a script that orchestrates many subagents, the workers that do the individual tasks (available on paid plans, with API access and on supported cloud platforms; Pro users turn it on in `/config`). The subagents a workflow spawns use Kwame's own permission rules, and Claude Code picks their permission mode by its rules for which mode a subagent runs in.

The fix belongs before the launch. Kwame works out which tools the agents will need for the sweep and adds them to his allow rules, then starts the workflow. That is how to avoid prompts during a long run.